A build engineer wrote broad rules long ago so that Claude Code would run his scripts without asking. In auto mode after an update, some of those scripts get blocked even though his rules seem to match them.

Claude Code 2.1.326 narrowed which wildcard rules auto mode honors. It ignores some wildcard shell allow rules, for example ones that name no program or that begin with `$HOME`, and the safety check decides those commands instead. Auto mode also started judging wildcard allow rules whose program is a Windows backslash path, which means such calls can be blocked.

Exact rules keep their allow, so spelling out the full command is the route that still holds for those Windows paths. In the 2.1.326 changelog, Anthropic said it planned to restore rules that start with `.\`.